**A one-off credential test from the terminal**

Tomasz is on call for a logistics company, and a colleague reports that an agent's connection to an MCP server looks broken. He has a terminal, an API key and two IDs, and he wants an answer without writing a script.

The beta `mcp_oauth_validate` endpoint of the Claude API probes an MCP OAuth credential in a vault against its MCP server, and one curl command calls it:

```bash
curl https://api.anthropic.com/v1/vaults/$VAULT_ID/credentials/$CREDENTIAL_ID/mcp_oauth_validate \
    -X POST \
    -H 'Content-Length: 0' \
    -H 'anthropic-version: 2026-10-21' \
    -H 'anthropic-beta: managed-agents-2026-04-01' \
    -H "Authorization: Bearer $ANTHROPIC_API_KEY"
```

The POST carries no body, which `Content-Length: 0` declares. The vault and the credential are both named in the URL. The `anthropic-beta` header carries the Managed Agents beta name `managed-agents-2026-04-01`, and the API key goes in the `Authorization` header as a bearer token.